Each line of `errors.jsonl` describes one failed attempt in an eval built with `/claude-api build-eval` for a Claude app. Five kinds of failure land there: an API error that persisted after retries, a tool exception, a case that hit its wall-clock ceiling, a grader crash, and a mismatch between the requested and served model. The line records the failure class and the retry count. If the call completed, it also records `model` and `usage`. In the report, every variant (such as `baseline` or `v1`) shows its error count beside its case count.